Dr. Nick Yuan, co-founder and AI Lead at the education company Solvely, explained in Anthropic's case study what first drew his team to Claude: its language capabilities. "When you talk to some other models, it's rigorous but feels more like a chatbot. Claude feels very personalized—like you're actually talking to someone," he said. Yuan called this communication style "super important for social science and humanities tutoring," because such questions require helping students understand concepts in a more humanized way.